`snapchat-ads` handles Snapchat advertising within the Social Ads by OG plugin in the Claude marketplace, under the description "Snapchat Ads with Opus Growth". According to the listing, it covers ad accounts, campaigns, ad squads and ads with delivery and review status, performance reports with breakdowns and attribution windows, creatives and media, and audiences.